An average review score under 3.8 across the trailing 90 days is red by default, with yellow covering 3.8 to 4.3 and green starting at 4.3. The direction of the score is judged separately: a slide greater than 0.3 is red, a dip of up to 0.3 is yellow, and a steady or improving score is green. Both scales are adjustable customer sentiment defaults in growth-pulse, a skill of Anthropic's small-business plugin.